**Member-owned plugins**

Member-owned plugins show `user` in `owner.type` and belong to a single member's personal marketplace in a Claude Enterprise organization. Through the Plugins API, an integration can read such a plugin's details and download its files. Deletion works too, provided the marketplace's source is `manual`. Two operations return `403`: uploading a version and choosing the served version, which is the version members receive. Who can use the plugin depends on its shares. The owning member alone manages those shares and picks the served version, and does both in claude.ai.